Before pointing live orders at its new setup, a print-shop automation company wants evidence that the pieces are connected. Its service turns customer order notes into job tickets with Claude, and so far the only check has been reading the configuration twice.

The company uses one user profile for its whole application under Enterprise Frontier Safeguards (EFS) on Claude Platform. It answered No to the question about end users, and it holds the key and bucket. The way to verify this setup is to send test requests and check that new objects appear in the bucket.

The test has a defined window: after the user profile is approved and before real traffic starts. Like every request on this path, the test requests carry the profile's ID in the `anthropic-user-profile-id` header and go through the workspace with EFS on.